**Decision guide: is tres-invoice-bill-matching the right TRES skill?**

The TRES Finance plugin for Claude Code contains many skills. The tres-invoice-bill-matching skill has one job: matching TRES ledger transactions to invoices and bills in an ERP (enterprise resource planning system), so that an open item can be closed against a blockchain transaction and optionally synced to Xero, QuickBooks Online or NetSuite.

*Do you want to match, link, close, reconcile or sync an invoice or bill against a blockchain transaction?* That is the intent the skill is meant to trigger on. Sample phrases include "match this invoice to a transaction", "set up this tx as AP", "match AP/AR" and "what bill does this tx pay", where AP means accounts payable and AR accounts receivable. The trigger is limited to explicit AP/AR matching or closing intent.

*Is the request only nearby?* The skill's description routes three neighbouring tasks elsewhere:

| What you want | Skill to use |
|---|---|
| A general explanation of a transaction | tres-tx-story |
| An explorer link ingested into the ledger | tres-explorer-tx-to-ledger |
| The ERP connection itself set up | tres-settings-management |

*Do you have something to start from?* At least one identifier is required. A transaction hash is the best case, because it pins the match immediately. An invoice or bill identifier also works, either the numeric internal ID or the human-facing `invoiceNumber` or `billNumber`, and you may supply both a hash and an identifier. If you cannot tell whether your identifier belongs to an invoice or a bill, the skill accepts it anyway and tries both lookups.